An engineer at a freight-tracking company wants a typed struct for the records that Anthropic commits when it logs access to the company's Claude data. She needs to know which fields the struct must always contain.

These records are leaves in the Access Transparency transparency log, a beta feature for eligible customers on the Claude Compliance API. A leaf is a version byte plus canonical JSON of an event's fields. Version `0x01` has 11 required fields and no optional field:

- `id`, `type`, `created_at`, `accessed_at`
- `organization_id`, `organization_uuid`, `workspace_id`
- `accessor_department`, `reason_code`
- `actor`, with nested `type` and `email_address`
- `resource_details`, with nested `type`, `id`, and `parent`

Her version `0x01` struct therefore has nine top-level fields plus two nested ones, and it always emits all 11 keys. A required field missing from the served event is written as `null`, not dropped.